# How to follow the work of the MCP Agents Interest Group

The Agents Interest Group (Agents IG) is the Model Context Protocol (MCP) community group that studies how agent-backed systems interoperate over MCP. These steps show where its work happens and what it is currently discussing.

1. **Check that your topic fits.** The group evaluates agent-backed MCP use cases, among them agent-as-tool, remote-agent, and supervisor/sub-agent patterns. It uses them to determine whether MCP needs an Agents Extension alongside Tasks, a topic owned by the Tasks and Events WG (Working Group).

2. **Find the meeting.** The group holds a Working Session every week. It lasts 30 minutes and covers technical discussion, research, and proposal review. Meetings are published at meet.modelcontextprotocol.io.

3. **Open the Discord channel.** The group's channel is `#agents-wg`.

4. **Look at the repository.** The group repository is on GitHub at modelcontextprotocol/agents-wg.

5. **Know who facilitates.** Luca Chang of Amazon Web Services is the Facilitator. The GitHub handle is @LucaButBoring.

6. **Review the open discussion topics.** The charter lists two. Both have the status In Progress, and neither has a target date.

| Discussion topic | Status | Champion |
| - | - | - |
| Agents Extension evaluation and recommendation | In Progress | TBD |
| Two-level agent definition proof of concept | In Progress | @LucaButBoring and @madhaviai |

A developer interested in the proof of concept therefore has two named champions to look for on GitHub, while the broader evaluation of an Agents Extension has no champion named yet. Because no target date is listed for either item, the charter gives no schedule for when they will conclude.